**How do I remove just one version of a skill with the Claude API without touching the rest?**

Use the Delete Skill Version endpoint, which is listed in the beta part of the Claude API reference. It targets a single version of a skill, and you call it with the HTTP DELETE method:

```
DELETE /v1/skills/{skill_id}/versions/{version}
```

Both the skill and the version you want gone are named in the path. Put the skill's identifier where `{skill_id}` appears and the version's identifier where `{version}` appears. A successful call comes back with status 200 and an object whose `type` is `skill_version_deleted`.